Tomasz maintains an internal dashboard at a publishing house that uses Claude Platform on AWS. He copied a request written for `api.anthropic.com` to check how much traffic a workspace is allowed, and now he is unsure which address to point it at from his AWS setup.

On Claude Platform on AWS, the List Workspace Rate Limits endpoint lives at a regional address, with the AWS region embedded in the hostname:

```
https://aws-external-anthropic.$AWS_REGION.api.aws/v1/organizations/workspaces/$WORKSPACE_ID/rate_limits
```

The part after the host, `/v1/organizations/workspaces/$WORKSPACE_ID/rate_limits`, matches the path used on `api.anthropic.com`. Tomasz therefore swaps only the host in the URL, setting `AWS_REGION` to his region and `WORKSPACE_ID` to the workspace he wants to inspect. The authentication changes as well: the AWS request is signed with SigV4 AWS credentials, using the same region value in the signing string `aws:amz:$AWS_REGION:aws-external-anthropic`.